# Troubleshooting: Claude API rejects a request that returns tool results

**Symptom.** Your code ran the tools named in Claude's `tool_use` blocks and sent back `tool_result` blocks, but the request failed. The failure might be a 400 error, or a message such as "tool_use ids were found without tool_result blocks immediately after". That message is a cue to inspect how the tool results are formatted in the message history.

**Check 1: Is a message sitting between the call and the result?** The `user` message with the results has to come right after the `assistant` message that contains the `tool_use` blocks. No other message may separate them. For async tools, whose results can be sent late, this requirement covers the first `tool_result` block for a call, and later blocks for the same call belong in later messages.

**Check 2: Does text come ahead of a result?** This ordering produces a 400 error:

```json
{
  "role": "user",
  "content": [
    { "type": "text", "text": "Here are the results:" },
    { "type": "tool_result", "tool_use_id": "toolu_01", "content": "15 degrees" }
  ]
}
```

All `tool_result` blocks go at the start of the content array, and any text follows the last one. Trailing text is correct when the assistant turn called only client tools, meaning tools that your code runs.

**Check 3: Does the 400 error name a server tool?** A server tool is one that runs inside the API instead of in your code. When the assistant turn also called a server tool that has no result block yet, the reply may hold nothing but `tool_result` blocks. Text placed after the results ends the turn early. If Claude called the server tool directly, the request then fails with a 400 error naming the unresolved tool. Removing the text block fixes this case.